**How do I approve or reject a tool call in a Managed Agents session?**

Send the session a `user.tool_confirmation` event. In Claude Managed Agents (beta), that event needs the ID of the tool call's event in `tool_use_id` and a `result` of either `"allow"` or `"deny"`. Here is a rejection in Python, where `event` is the tool call received from the stream:

```python
client.beta.sessions.events.send(
    session.id,
    events=[
        {
            "type": "user.tool_confirmation",
            "tool_use_id": event.id,
            "result": "deny",
        },
    ],
)
```

Field names vary by SDK. The ID parameter is `toolUseId` in Java, `toolUseID` in PHP, and `ToolUseID` in C# and Go. C# and Go also capitalize the decision field as `Result`.